# How to get an `org:admin` token that works on Anthropic organization webhooks

The organization webhooks endpoints of the Anthropic Admin API, at `/v1/organizations/webhooks`, have a rule about workspace binding. An OAuth token with the `org:admin` scope may be bound to a workspace. On Admin API endpoints that binding does not limit the token to its workspace, but the webhooks endpoints refuse a token whose workspace is anything other than the Default Workspace. Three credentials do work there: an Admin API key, a token bound to the Default Workspace, and a token bound to no workspace. These steps produce the third kind with the `ant` CLI.

**1. Log in under a profile that does not exist yet.** Request `org:admin` as the sole scope and give the base URL explicitly. The profile name `org-webhooks` is arbitrary, provided that it is new.

```bash
ant profile list   # note the active profile, marked *
ant auth login --profile org-webhooks --scope "org:admin" --base-url https://api.anthropic.com
```

All three conditions belong to the recipe: a new profile, no second scope, and `--base-url https://api.anthropic.com`.

**2. Clear the variables that would interfere.**

```bash
unset ANTHROPIC_API_KEY
unset ANTHROPIC_BASE_URL
```

The first line matters because of precedence: when an API key and an auth token are both in the environment, the SDK and the CLI authenticate with the key. The second keeps the admin token from going to a proxy or gateway named in that variable.

**3. Export the token.**

```bash
export ANTHROPIC_AUTH_TOKEN=$(ant auth print-credentials --profile org-webhooks --access-token)
```

**4. Clean up when finished.** Unset `ANTHROPIC_AUTH_TOKEN`, switch back to the earlier profile with `ant profile activate`, and restore `ANTHROPIC_BASE_URL` if it had been set.